**Q: My manager wants to know how many people who first showed up in a given month were still active one and three months later. What query does that?**

That is cohort retention, and the `sql-queries` skill in Anthropic's data plugin has a pattern for it. Each user gets a cohort month from `DATE_TRUNC('month', first_activity_date)`. Monthly activity is attached with a `LEFT JOIN` on `user_id`, and results are grouped by cohort month. The query counts the cohort's size plus distinct users active in month 0, month 1 and month 3.

```sql
WITH cohorts AS (
    SELECT
        user_id,
        DATE_TRUNC('month', first_activity_date) as cohort_month
    FROM users
),
activity AS (
    SELECT
        user_id,
        DATE_TRUNC('month', activity_date) as activity_month
    FROM user_activity
)
SELECT
    c.cohort_month,
    COUNT(DISTINCT c.user_id) as cohort_size,
    COUNT(DISTINCT CASE
        WHEN a.activity_month = c.cohort_month THEN a.user_id
    END) as month_0,
    COUNT(DISTINCT CASE
        WHEN a.activity_month = c.cohort_month + INTERVAL '1 month' THEN a.user_id
    END) as month_1,
    COUNT(DISTINCT CASE
        WHEN a.activity_month = c.cohort_month + INTERVAL '3 months' THEN a.user_id
    END) as month_3
FROM cohorts c
LEFT JOIN activity a ON c.user_id = a.user_id
GROUP BY c.cohort_month
ORDER BY c.cohort_month;
```